**Q: I keep seeing "workspace pairing" in the Claude Tag admin settings. What is that?**

A workspace pairing is the link between Slack and your Claude organization. In Claude Tag, each pairing connects one Slack workspace, or one Slack Enterprise Grid, to a Claude organization so that `@Claude` can run there. If your organization has already finished Claude Tag setup, you have at least one, because the first pairing is created during setup. Paired workspaces are listed under **Connected workspaces** on the **General** tab of **Claude's access > Channels > Slack**. You can add more pairings later, provided you are an Owner in your Claude organization and a Workspace Admin (or Grid Org Admin) in the Slack workspace you're adding.